An IT administrator, Farid, has wired up a long list of internal actions for his Claude-based helper. Any one request needs only one or two of them, yet every definition takes up room in the context.

The tool search tool handles this. Tools marked `defer_loading: True` start outside Claude's context. Claude searches the catalog, only the matching definitions load, and it calls the right one. The Building blocks README in Anthropic's `anthropics/cwc-workshops` repository says tool search is generally available for catalogs up to 10,000 tools.

The workshop demonstrates it with sixty deferred admin tools:

```bash
python 03_tool_search.py
```

In the output, `search →` is Claude querying the catalog, `loaded →` lists the only definitions that entered the context, and `call →` is the call. The last line compares tokens. Farid can change `TASK` to something needing two different services and watch what loads.